Marco, a designer at an insurance firm, keeps watching his AI-built mockups get discarded. They convey the idea, then an engineer starts over. Anthropic's case study on Bolt, the StackBlitz app-building tool, describes the cause: most companies don't keep their design system in one place. Typography sits in a Google Doc, components are scattered across Figma files, Storybook instances and GitHub repositories, and spacing or layout guidelines might be in a wiki or only in an engineer's head. The case study calls this gap a major barrier to enterprise adoption of AI development tools. Without access to the company's actual design language, a prototype looks generic and doesn't match internal standards, so it becomes a throwaway that an engineer rewrites entirely before it can ship. Bolt's design system agent addresses this by consolidating those sources into a unified system.